**Q: What does Anthropic's synthesize-research skill check when it analyzes the numbers from a survey?**

Five things make up quantitative survey analysis in the synthesize-research skill of Anthropic's product-management plugin. Response rate comes first, as a question of how representative the sample is, since low rates may introduce bias. Distribution means examining the shape of the responses and not only their averages. Segmentation breaks responses down by user segment, because aggregates can mask important differences. Statistical significance calls for caution, with small samples, about drawing conclusions from small differences. Benchmark comparison asks how the scores compare with industry benchmarks or with previous surveys.